Oluwaseun is writing a runbook for a tutoring-software company that uses Claude on Google Cloud (Anthropic managed). One step must register a school client's KMS key, and he wants a complete command to paste in.

That step calls the beta Create External Key endpoint, which creates an external key config: an organization-owned record of a key that workspaces attach to for encryption.

```bash
curl https://claude.googleapis.com/v1/projects/$ANTHROPIC_GOOGLE_CLOUD_PROJECT/locations/global/claudeOrganization/invoke/v1/organizations/external_keys \
    -H 'Content-Type: application/json' \
    -H 'anthropic-version: 2026-10-21' \
    -H "Authorization: Bearer $(gcloud auth application-default print-access-token)" \
    -d '{
          "provider_config": {
            "kms_arn": "arn:aws:kms:us-east-1:111122223333:key/abcd1234-5678-90ab-cdef-000011112222",
            "type": "aws"
          },
          "user_profile_id": "uprof_01SDCCSbTxrXDpWc1phhtcfK"
        }'
```

A Google access token authenticates the call. This body names an AWS KMS key and binds it to a user profile, which represents one customer. His runbook warns that the binding can't be changed later and that only a Workspace with the same profile can attach the key.